**Q: I saw something called Revolut X in the Claude marketplace. What does it actually do, and who built it?**

Revolut X is a plugin listed in the Claude marketplace, and it is made by Revolut LTD. It connects Claude to Revolut X so that you can do four kinds of work by asking in plain language: check your balances, view your orders, analyze markets, and backtest trading strategies. The listing describes it this way: "Check balances, view orders, analyze markets, and backtest trading strategies on Revolut X. All through natural language in Claude." So instead of issuing commands yourself, you describe what you want in the conversation with Claude. The marketplace page for the plugin has an "Add to Claude" button for adding it.